A product manager, Sofia, hears in a meeting that the Model Context Protocol (MCP) has "dropped a bunch of features." She needs to tell her customers whether anything their integrations use is already gone from the specification.

The MCP Deprecated Features registry has a Removed section that answers this. As of specification revision 2026-07-28, no features have been removed under the feature lifecycle and deprecation policy. The features people are talking about are Deprecated, which means they remain part of the specification while being scheduled for removal.

Sofia can also use the registry to spot future changes. When a Deprecated feature is removed, its row moves from the Deprecated table to the Removed section, along with a link to the changelog entry that records the removal. That linked changelog entry is a normative record she can cite.